Porters at a hospital receive transport jobs from a dispatch agent built on Claude. Before launch, the developer wants a script that scans every tool definition for patient details, and needs to know where in a schema to look.

The agent relies on strict tool use (`strict: true` on a tool in the Claude API) to keep arguments matched to their JSON Schema. The feature is HIPAA eligible, provided protected health information (PHI) is kept out of tool schema definitions. Four places in `input_schema` need checking:

- Property names, such as a field named after a patient.
- `enum` values, such as a list of admitted patients.
- `const` values, such as one person's fixed record number.
- `pattern` regular expressions that embed such identifiers.

Compiled schemas are cached separately from message content and lack the PHI protections of prompts and responses. An `enum` of `"wheelchair"` and `"stretcher"` describes equipment and names nobody.